After an administrator at a furniture maker switched off reporting to Anthropic, a developer noticed that his plugins in local Code sessions no longer updated by themselves. He suspects a broken install.

It is a side effect of the configuration. In Claude Desktop on 3P, the keys `disableEssentialTelemetry` and `disableNonessentialTelemetry` disable Claude Code's crash reporting and usage telemetry to Anthropic in Code sessions, as they do in the Claude tab. The second key does one more thing: `disableNonessentialTelemetry` also stops automatic plugin updates in local Code sessions.

A user can bring the updates back. The stop on plugin updates holds unless the user sets Claude Code's `FORCE_AUTOUPDATE_PLUGINS` variable, so the developer can set that variable, and the administrator should know that this exception exists before relying on plugins staying unchanged.